For months, a typeface foundry has copied Claude's suggested commands by hand onto the build machine that holds its font compiler, then pasted the output back. The lead developer wants that loop automated without relocating the machine.

A self-hosted sandbox in Claude Managed Agents (beta) performs this relay, dividing the work between two sides:

1. Claude, running on Anthropic's side, determines which tool to call next.
2. A worker, a program the foundry runs, carries out the bash or file tool call on the build machine.
3. The worker sends the result back, so Claude can pick the following step.

The model never moves onto the foundry's hardware; only tool execution happens there. If the foundry has an in-house kerning checker, the worker can also serve it to the agent as a custom tool.